**I'm new to this. I want Claude to build me a fillable PDF form, but I have no idea how to phrase the request. What should I tell it?**

Give Claude four things when you ask for an interactive PDF form, meaning one that people complete in their PDF reader:

1. The kind of form you need, such as a conference registration form.
2. The information you want to gather.
3. Who will fill it out.
4. Any specific fields or sections it should include.

For example, you might say that you're organizing a three-day conference, that attendees will register digitally, and that the form needs sections for attendee information, registration details, session interests and communication preferences. You don't have to explain how to build the fields, because Claude takes care of the technical side.